**Design note: keeping a team's competitor answers current and consistent with Claude Cowork**

*Problem.* Competitors ship features and change prices without notice, and several groups in a company field questions about them. A comparison needs good inputs, one shared standard and regular refreshes.

*Inputs: connectors.* A connector lets Claude work directly with one of your systems. Each tool gets its own connector, and you decide permissions and access. Google Drive holds the positioning doc, the messaging framework and the previous comparison deck. Slack holds the #competitive channel, where the question arrives and the answer returns. HubSpot is an optional third connector that contributes win/loss notes and deal context.

*Standard: a shared skill.* After one comparison is finished, it can be saved as a custom skill named `/competitor-comparison`, which stores your positioning, your deck template and your matrix columns. Sharing that skill means PMM (product marketing), sales enablement and the field all answer a given competitor question the same way.

*Refresh: a scheduled task.* Open Scheduled in the sidebar, or ask Claude directly:

```text
Set up a scheduled task for the 1st of each month: run /competitor-comparison against the competitor's public pages and the sources in this folder, refresh the Excel matrix, and draft a summary of what changed for me to post to #competitive.
```

In this setup Claude drafts the change summary and you post it to the channel.

*Constraint.* The prompt refers to a folder of source files on your computer. Claude can access that folder during a scheduled run only if the computer is on and awake with the Claude desktop app open.